The Claude Sonnet 3.5 models are retired on the Claude Platform. Anthropic retired them on October 28, 2025, and all requests to them return an error. Claude Sonnet 3.7 was part of the same day's news but at a different step: on that date Anthropic announced the deprecation of Claude Sonnet 3.7.